Priya runs a small tutoring company and wants her students to attend lessons inside her iPhone app, without switching to a separate video app. Her developer asks whether Claude has any guidance for this kind of build.

The partner-built Zoom plugin, found in the anthropics/knowledge-work-plugins GitHub repository, includes a skill for exactly this case: `zoom-meeting-sdk-ios`. Its file sits at `partner-built/zoom-plugin/skills/meeting-sdk/ios/SKILL.md`. The skill is intended for native iOS apps that embed Zoom meeting capabilities through the Zoom Meeting SDK. To use it, the developer installs the Zoom plugin directory as a local Claude plugin. The plugin as a whole helps plan, build and debug Zoom integrations, and this skill is the part devoted to meetings embedded in iOS apps.